Tomasz, a hobbyist game developer on Claude Pro, has been removing old debugging chats one by one and still has forty left. He also has artifacts in his library that he wants to keep.

The web version of Claude (claude.ai) can delete several conversations at once on consumer plans such as Claude Free and Claude Pro. Tomasz goes to his recent chats and first narrows the view: he selects the library's "Chats" tab, or sets Type to "Chats" (on Recents, if he sees tabs). That step matters, because otherwise "Select all" picks artifacts too.

Next he hovers over a conversation, clicks the "⋮" button on the right side and clicks "Select." He ticks the checkbox on the left of each additional conversation, or clicks "Select all" at the top. To finish, he clicks "Delete" and then "Delete" again in the confirmation prompt.